**Planning customer records before the first link**

Two of a developer's customer records can't both bill the same Claude organization through one app, and one record can't bill two organizations through it either. For that reason, the pairing of records to organizations is worked out ahead of time, before any customer is linked. The records are user profiles, kept in the developer's own organization, and the limit is a rule of Linked billing, in beta on the Claude API.